**A 400 error after dropping the advisor mid-conversation**

A Messages API request can fail with a 400 error when two conditions meet: the message history includes thinking blocks from earlier turns, and the advisor entry has been taken out of `tools`. This matters to applications that stop using Claude Platform's beta advisor tool (`advisor_20260301`), which lets an executor model consult a stronger model, once a budget is spent. The fix is to give `prefix_mismatch_behavior` the value `"drop_block"`.